# How to follow a custom drag built from `left_mouse_down` and `left_mouse_up`

The browser toolset in the Claude beta Messages API has two actions that are paired to perform a custom drag. These steps show what to read in the calls.

**1. Find the press.** `left_mouse_down` presses and holds the left mouse button at a viewport coordinate. Its input type, `BetaBrowserLeftMouseDownInput`, gives that point as `target`, a `BetaBrowserCoordinateTarget` in viewport pixels. An input with illustrative values looks like this:

```json
{
  "target": { "type": "coordinate", "x": 200, "y": 150 }
}
```

**2. Check the tab.** The input above has no `tab_id`, so the press applies to the active tab, which is the default when the field is omitted. When present, `tab_id` is a string or null, and it names the tab to act on. The input of `left_click_drag`, the action that presses, drags and releases in a single call, accepts the same optional field with the same default.

**3. Find the release.** `left_mouse_up` lets go of the left mouse button at a viewport coordinate. Its input type is `BetaBrowserLeftMouseUpInput`, and it is the partner of `left_mouse_down` in a custom drag.

**4. See who made the call.** Browser tool use blocks such as `BetaBrowserLeftMouseDownToolUseBlock` and `BetaBrowserLeftClickDragToolUseBlock` may carry `caller`, typed as `BetaToolUseCaller`. The field is optional. It reports whether the model invoked the tool call directly or a server tool invoked it on the model's behalf.